Look at your IAM role names before anything else. For a new Amazon S3 bucket meant as customer-owned storage (External Storage, Enterprise Frontier Safeguards beta), fixed names like `anthropic-efs-ingest` fail activation; the remedy is deleting the External Storage, registering a new bucket name, and using Anthropic's setup file. If names aren't the cause, verify that the setup came from that file, and lastly look for an AWS organization policy that blocks Anthropic. This order applies when the Admin API activate error's first `message` begins "Anthropic could not assume the verify role".